**`CLAUDE_CODE_REMOTE`**

`CLAUDE_CODE_REMOTE` is an environment variable that is given the value `true` automatically whenever Claude Code runs as a cloud session. It exists to be read: a hook or setup script can inspect it to learn whether it is executing in a cloud session and branch on the result, as this Bash snippet does.

```bash
if [ "$CLAUDE_CODE_REMOTE" = "true" ]; then
  echo "cloud session"
fi
```